**Step 5 of the `v1beta1` move, used as a recovery**

Step 5 records `v1beta1` as the only stored version of each Agent Sandbox resource type. It also repairs self-hosted Claude Managed Agents on a GKE cluster that reached 1.37.2-gke.1325000 before the move ended. There, a type that still records `v1alpha1` blocks every sandbox from starting or resuming, and the dispatcher logs `failed to convert object version`. The repair could leave every object of a type unreadable. Ask Google Cloud support first, unless step 4, which stores every object as `v1beta1`, patched them all on 1.36.3-gke.1767000 or a later 1.36 version.